### API key as the Basic auth username in Claude Tag

*Odd one: this billing service wants HTTP Basic auth, but all it gave me is an API key, which it expects as the username. Can Claude Tag do that?*

It can. Create a `basic` credential on the Claude Tag Bundle, put the API key in `username`, and send an empty string as `password`:

```json
{"type": "basic", "username": "YOUR_API_KEY", "password": ""}
```

That object is the credential's `auth`. Don't omit `password`: both fields are required, even though an empty string is allowed for the password. Both are also secret, so neither the key nor the password comes back in API responses. The Claude Tag API is a beta that only Claude Enterprise organizations can call.